A Go developer at a freight-quoting startup is copying a colleague's Java notes on upgrading a workspace by API, and the field names in the notes don't match his own code.

Both are turning on Enterprise Frontier Safeguards (EFS) for an existing workspace with the Admin API. That takes one request that attaches the bucket and turns off Human Review together, with the same bucket named in both storage fields. The fields are spelled by language:

| Language | Field names |
| --- | --- |
| Base names | `safeguards_storage`, `transcripts_storage` |
| Java, PHP | `safeguardsStorage`, `transcriptsStorage` |
| C#, Go | `SafeguardsStorage`, `TranscriptsStorage` |

In Go he sets `SafeguardsStorage` and `TranscriptsStorage` to one bucket. Doing it in one request matters because Anthropic can refuse to attach a bucket while Human Review is on. EFS can't be turned on for the Default Workspace or a Legacy zero data retention workspace, and linked workspaces follow separate rules.